A developer who wants every tool definition cached across turns of a Claude API conversation needs one marker on the final entry of `tools`. Everything from the first tool through that entry becomes the cached prefix. The marker is the `cache_control` field with the value `{"type": "ephemeral"}`. In this request fragment, both `get_weather` and `get_time` are covered:

```json
{
  "tools": [
    {
      "name": "get_weather",
      "description": "Get the current weather in a given location",
      "input_schema": {
        "type": "object",
        "properties": { "location": { "type": "string" } },
        "required": ["location"]
      }
    },
    {
      "name": "get_time",
      "description": "Get the current time in a given time zone",
      "input_schema": {
        "type": "object",
        "properties": { "timezone": { "type": "string" } },
        "required": ["timezone"]
      },
      "cache_control": { "type": "ephemeral" }
    }
  ]
}
```